`{ auto = {} }` is the Terraform spelling of the Claude API object `{"type": "auto"}`. Anthropic's official provider, `anthropics/anthropic`, moves the value of the `type` tag into the key position. The `configs` list of a Managed Agents agent toolset follows a similar pattern: each entry is keyed by the name of the tool it configures. The provider is in beta, so expect breaking changes.

```hcl
default_config = { permission_policy = { auto = {} } }
configs = [
  { web_fetch = { enabled = false } },
]
```